Yusuf set up Claude Code to validate a configuration file every time it is edited. The check runs when Claude edits the file directly, but it stayed silent when Claude rewrote the file with a shell command, and again when a code generator in another terminal overwrote it.

He had used a `PostToolUse` hook matching `Edit|Write`. That event runs after a tool completes successfully and matches on tool name. Claude Code doesn't run a `PostToolUse` hook matching `Edit|Write` when a `Bash` command or a process outside Claude Code rewrites the same file.

What Yusuf cares about is the file, whatever wrote it, so the right event is `FileChanged`. A `FileChanged` hook runs when a specific file changes on disk, which covers Claude's edits, `Bash` commands, and the outside generator.